Tomás runs HR at a small nonprofit that has just hired a grant writer. He needs to invite her, check the current roster, look up one colleague's record and see health enrollments. All of this lives in the nonprofit's Justworks account.

The Justworks Official MCP Server, a Claude marketplace listing that connects a Justworks account to Claude, uses the word "member" in the names of its people-related tools. They include list_members, get_member_by_id, invite_member and list_custom_field_values_by_member_id. The server also offers list_health_enrollments. Judging by the names, invite_member matches the new hire, list_members matches the roster, get_member_by_id matches the single lookup and list_health_enrollments matches the enrollment check. Member rosters are among the data the listing says HR admins can access, so Tomás begins by connecting the nonprofit's Justworks account.